What evidence backs a reported risk, and what fix is recommended? In self-hosted Claude Managed Agents, both answers appear alongside the finding itself once a check of agent sessions has ended. Choose the risk you want to look into, then choose a session, and the details are shown. All of this happens in the console on your server, on the page named **Risk detection**.